A museum is captioning its catalog with an overnight shell script on a Compute Engine VM. The script obtains Claude API access from its Google identity once at startup, and later in the night its credential has run out.

Both tokens in Workload Identity Federation (WIF), the exchange of a Google-signed identity token for a Claude API access token, have limited lives. Google identity tokens expire after roughly 1 hour, and the access token's lifetime arrives as `expires_in`, in seconds.

A shell script that outlasts `expires_in` has to renew things itself: refresh on a timer and repeat the exchange at `POST /v1/oauth/token`. The alternative is an Anthropic SDK with a token provider, a function returning a fresh identity token from the metadata server (`identity_token_provider` in Python). The SDK then calls the provider again and redoes the exchange automatically before expiry.